A freelance Node.js programmer has a client asking for real-time processing of Zoom meetings, and he has never touched that part of Zoom. He wants something small to run before reading anything long. The relevant product is Zoom RTMS (Real-Time Media Streams), and the repository list in the Zoom plugin for Claude, part of Anthropic's knowledge-work-plugins repository, names three official entry points. Because he works in Node.js, `rtms-quickstart-js` fits directly: it is the Node.js quickstart. `rtms-developer-preview-js` is a hello world, labelled as a developer preview. For a wider set of examples, `rtms-samples` holds the official RTMS sample apps. Each one lives under github.com/zoom, for instance github.com/zoom/rtms-samples.